Wondering whether your seat on a Claude Team or Enterprise plan is Standard or Premium? Unless you have an Admin, Owner, or Primary Owner role, Claude won't show you, so the way to find out is to ask an Owner or Admin in your organization. People with those roles can look it up by opening Organization settings > Members and reading the Tier column.